Challenging accuracy, supplying sources, and deciding what to include are the tasks requiring human judgment that took up one product marketer's time while Claude drafted customer collateral, in place of hours of research and writing. One correction was hers to catch: the Slack thread had been truncated, which skewed the framing, and she fixed this by pasting in fuller context. Anthropic's August 2026 article gives this account of Hema Thanki's work with Claude Tag.